A spreadsheet agent reads a skill, a file of instructions about pivot tables. In tests the developer pastes the file's text into the system prompt and scores look good, yet she wants to know whether the deployed agent ever opens the file on its own.

When `/claude-api hillclimb` iterates on a skill or instruction file, how that file reaches the model during the eval decides what is measured:

- Appended directly into the system prompt, it isolates one question: is the content good?
- Loaded through the app's real skill-discovery path, it also tests whether the model finds the file and uses it.

Both setups are valid, and the workflow asks which one the user wants. Her question is the second kind, so she chooses the discovery path, and the eval runner has to be changed to load the skill that way.